An IT administrator is preparing new laptops for a team of PHP developers who use Claude Code. He is writing the setup checklist and wants to be sure nothing is missing for the PHP code-intelligence plugin the team asked for.

That plugin, PHP LSP, has one stated requirement: Intelephense must be installed globally. Intelephense is the PHP language server that the plugin integrates into Claude Code to provide features such as code completion, go to definition and real-time diagnostics for `.php` files, so the plugin depends on it being present. The install command uses npm, with `-g` for a global installation:

```
npm install -g intelephense
```

His checklist therefore lists this command on every machine, together with installing the PHP LSP plugin itself.